How long to wait after a cluster upgrade is anyone's guess at a fitness-coaching app, so an engineer has set a kitchen timer. The app uses self-hosted Claude Managed Agents on Google Kubernetes Engine (GKE), and the cluster was just upgraded to 1.36.3-gke.1767000 as step 1 of moving from Agent Sandbox `v1alpha1` to `v1beta1`.

One command replaces the timer. It asks for all four sandbox resource types at `v1beta1` in the `cma` namespace:

```bash
kubectl -n cma get sandboxes.v1beta1.agents.x-k8s.io,sandboxclaims.v1beta1.extensions.agents.x-k8s.io,sandboxtemplates.v1beta1.extensions.agents.x-k8s.io,sandboxwarmpools.v1beta1.extensions.agents.x-k8s.io
```

The engineer continues to step 2, editing the sandbox values files, as soon as the command returns no error. A `conversion webhook` error in the first few minutes calls for running the command again. Since sandboxes can stop working from the cluster upgrade until the move ends, continuing promptly matters more than padding the wait.